**What do I have to confirm before an ip-legal cease-and-desist goes out?**

The pre-delivery gate in the cease-desist skill of Anthropic's claude-for-legal ip-legal plugin lists five confirmations before the letter leaves:

1. The rights are valid: registered ("pulled from the register, not assumed") or solidly common law with evidence of acquired distinctiveness.
2. The claim is colorable, meaning a reasonable practitioner would make it on these facts.
3. The demand is proportionate.
4. Whoever has authority to start a fight has approved.
5. The Step 5.5 counterparty diligence, the skill's pre-draft check on the recipient, was presented and confirmed.

Of the fifth item, the gate says "Not conditional. Required."